**Claude Code was fine yesterday, then it updated on my Windows box and now I get `'claude' is not recognized`. A coworker sees `Couldn't start C:\Users\you\.local\bin\claude.exe`. Where do we begin?**

Both of you should start by looking for `%USERPROFILE%\.local\bin\claude.exe`, because the next step depends on whether that file survived the update.

- If the file is there and the message is "not recognized", verify your PATH.
- If the file is there and the message is "Couldn't start", apply the fix that the message itself gives.
- If the file is gone, restore it from its backup, which sits in the same directory under a name starting with `claude.exe.old.` and ending in a numeric timestamp.